**Beyond payments, subscriptions and settlements, does the Mollie MCP server list anything else, say webhooks?**

It does. The tools shown for the Mollie MCP server on its Claude marketplace listing also include CreateWebhook, GetOrganizationDetails and GetClientDocs. So webhooks appear in the list through a creation tool, while organization details and client docs appear through "Get" tools. The listing gives these three by name only, in the same alphabetical list as tools such as CreatePayment, CreateSubscription and GetBalance. All of them belong to the toolkit that the server makes out of the Mollie API for AI agents.